Daniel maintains a shared service and reviews most of its incoming changes. His colleagues have begun asking Claude in Slack to fix small things, and he wonders where that work will show up. He also wonders whose name will be on it: the colleague who typed the request, or someone else.

Claude Tag uses its own GitHub identity. Anything it opens on GitHub is authored by the Claude GitHub App, not by the person who asked in Slack. If a colleague requests a docs update in `acme/data-pipeline`, the resulting draft pull request lists the Claude GitHub App as its author.

For Daniel, the review routine stays the same. The pull request appears in the review queue like any other, and he opens and reviews it there. This holds for the repositories an admin granted to the Slack channel where the request was made.